ITPM usage, the amount that a request takes from the Claude API's input tokens per minute rate limit, is worked out in two stages. The API makes an estimate at the beginning of each request. During the request, it adjusts that estimate so that it reflects the actual number of input tokens used. The opening figure is therefore provisional.